**Q: So an uncapped advisor consult always runs 4,200 to 5,900 tokens? I'll put that in our capacity spreadsheet.**

Leave that number out unless your tasks resemble the test it came from. It's the mean uncapped output Anthropic measured for the Claude API's advisor tool (beta) on a hard reasoning benchmark, and hard reasoning draws substantially longer advice from the advisor model, the stronger model that your executor consults. Lighter workloads typically see 1,400 to 1,800 tokens.

The benchmark is useful for sizing the savings ratio from setting `max_tokens` on the advisor tool definition: roughly 7x less output at 2048 and roughly 10x less at 1024. It isn't a universal baseline. For your spreadsheet, take real values from `output_tokens` on the `advisor_message` entries in `usage.iterations`.